**We run on AWS. Do the Claude Cookbooks point to anything for that, and will the AWS code work with Claude as is?**

The README of the Claude Cookbooks (anthropics/claude-cookbooks on GitHub) lists two additional AWS resources. The first is Anthropic on AWS, the aws-samples/anthropic-on-aws repository, which has examples and solutions for using Claude on AWS infrastructure. The second is AWS Samples, a collection of code samples from AWS that can be adapted for use with Claude. Don't count on that second collection working unchanged: the README warns that some of its samples may require modification to work optimally with Claude.